**Confirmed we're on Entra v1.0 tokens and staying there. How do I register the issuer with Anthropic?**

Register `https://sts.windows.net/<TENANT_ID>/`, written exactly as your decoded token's `iss` claim carries it, trailing slash included. In the Claude Console, open the Workload identity page, click **Connect workload**, choose the **Microsoft Entra** tile, and set the **Token issuer** selector to **v1 (sts.windows.net)** rather than **v2.0 (login.microsoftonline.com)**. The v2.0 option corresponds to `https://login.microsoftonline.com/<TENANT_ID>/v2.0`, which a v1.0 token doesn't carry. A federation issuer whose `issuer_url` differs from `iss` makes the Claude API token exchange fail with a `401` `authentication_error` reading `Authentication failed`.